**Q: I have an ask rule on `git push` in Claude Code, so `/ship` can't push on its own, right?**

On GitHub, that's mistaken. When you run `/ship` in a terminal, it still commits and pushes even with an ask rule on `git push`. The same holds with a managed hook on shell commands. You do get a line ending in `(esc to cancel)` before the commit and again before the push, and pressing `Esc` within a few seconds cancels.

GitLab, Bitbucket, and Azure DevOps behave differently. With either an ask rule on `git push` or a managed hook on shell commands, `/ship` in a terminal leaves the commit and push to you.